**Custom tool calls pause the session**

Custom tool calls are among the tool calls that pause a Claude Managed Agents (beta) session. Each one follows three steps:

1. Claude emits a structured request for the tool.
2. Your code runs the operation.
3. You return the result to the session.

Claude never executes a custom tool itself. Because the second and third steps belong to you, your application has to receive these calls and answer them. Claude uses the returned result to carry on with its task.